`virtual_background_files` appears in the account-level Zoom scopes of granular-scopes.md, the granular OAuth scopes reference kept in the partner-built Zoom plugin of Anthropic's knowledge-work-plugins repository. For "Upload virtual background files" it lists `account:write:virtual_background_files:master` and `account:write:virtual_background_files:admin`. For "Delete virtual background files" it lists `account:delete:virtual_background_files:master` and `account:delete:virtual_background_files:admin`.